Factual status reports in place of self-celebratory ones, wording that sounds a little more colloquial and less like a machine, and detailed recaps that may be missing: these are the differences to expect when comparing Claude's latest models with previous ones. Together they make up a more concise and natural communication style. The missing recaps are a default that prompting can change, so ask for a summary when you want one. Because some models, such as Claude Opus 5 and Claude Fable 5.1, differ from these defaults, check the prompting guidance for the model you run.